The morning meeting is an hour away, and an operations manager has learned that her ERP pull runs three days longer than her production export. She needs to know whether she can still get numbers today.

In the Claude for Manufacturing plugin, the data-consolidate skill calls this a date-window mismatch (Class 7): two sources covering different date ranges. It proposes two options and leaves the decision to the user. She can narrow the join to the overlapping window, the days both sources cover, or she can wait for the next export and re-run.

Whichever she picks, the skill tells Claude to report the overlapping window explicitly. The reason is that every total reported below it is scoped to that window, so a reader needs the dates to know what a total includes.